Whether a person can see the features Anthropic announced on November 10, 2026 for opening tools inside Claude depends on one of two events: their account being updated with the new Claude, or their organization switching it on. That new Claude experience joins chat and Cowork. At the time of the announcement, Anthropic said it was delivering these expanded interactive connector features to every plan, both in the Claude desktop app and on the web.